**Q: Two ledgers connected. How does Anthropic's small-business plugin know which one to take totals from, and must I repeat my choice?**

You name it yourself. The plugin's router, the component that matches a plain-English request to a skill, has a multiple-choice question at its Step 5, and your answer there sets the source of record. That term means the one connector that supplies single-place figures such as a cash balance or a revenue total when two vendors in a category are connected. Per `shared/connector-neutrality.md`, the answer sticks for the session, so you don't repeat it within that session, and it can also be stored in the business context.